**Before and after: tightening a Python browser driver**

A prototype built on the beta browser toolset in Anthropic's Python SDK began with this construction, where `url_policy` vets `navigate` URLs using the developer's `is_allowed(url)` function and `make_confirm()` returns an approval callable:

```python
browser = MyBrowser(
    backend,
    configs={"file_upload": {"enabled": True}},
    confirm=make_confirm(),
    url_policy=url_policy,
)
```

Its uploads all failed. With no `file_policy`, the SDK turns away any upload that gives a path or a document ID, even though the member is enabled. The fix adds one, while keeping the `confirm` callable that `file_upload` requires. The driver class must implement `file_upload`.

```python
from anthropic.tools.browser import BetaLocalFilePolicy

browser = MyBrowser(
    backend,
    configs={"file_upload": {"enabled": True}},
    confirm=make_confirm(),
    url_policy=url_policy,
    file_policy=BetaLocalFilePolicy(
        upload_roots=["/task/uploads"],
        download_dir="/task/downloads",
        expose_download_paths=False,
    ),
)
```

The policy names `/task/downloads`, but preparing it is the developer's job: create it with mode `0700`, mount it `noexec,nosuid,nodev`, and place it where Claude's shell or file tools cannot reach.

The prototype also checked nothing beyond `navigate`. The revised class filters page requests with the same `is_allowed`, so the rules are written once:

```python
class MyBrowser(BetaAbstractBrowserToolset20260801):
    ...

    # Registered on a Playwright browser context with context.route("**/*", self._guard)
    def _guard(self, route):
        if not is_allowed(route.request.url):
            return route.abort("blockedbyclient")
        route.continue_()
```

A refused request is aborted and an accepted one continues. Redirect hops, WebSocket handshakes, and requests from service workers never arrive at `_guard`, so they need separate handling.